Claude used to read tank levels from a brewery's sensor service without trouble. Then a developer edited the rule so that Claude could also log batches, sending just the one new method, and the reads began to be refused.

The rule is a Claude Tag domain entry, an allow entry that started with the default `GET`, `HEAD`, and `OPTIONS`. In an update, each list that you send overwrites the stored list and is not appended to it. Sending only `POST` therefore dropped the other three methods. The repair, in the Python SDK, lists all four:

```python
client = anthropic.Anthropic()

domain = client.beta.organization.claude_tag.bundles.domains.update(
    "apr_01Tk7mWb4XcQ9dF2yLs8Vn3e",
    bundle_id="capp_011CZkZjLP1cWxj5EtMmdgbq",
    match={"methods": ["GET", "HEAD", "OPTIONS", "POST"]},
)

print(domain.match.methods)
```

The hosts are left out, so they keep their values. The Claude Tag API is in beta, is limited to Claude Enterprise organizations, and needs `write:claude_tag` for changes.